**Redacting a memory version from a shell on Amazon Bedrock**

To redact one recorded change to a memory from the command line, set shell variables for the AWS region, the AWS credentials, the memory store ID (`memstore_...`) and the memory version ID (`memver_...`), then send a bodiless POST:

```bash
curl https://bedrock.$AWS_REGION.amazonaws.com/anthropic/v1/memory_stores/$MEMORY_STORE_ID/memory_versions/$MEMORY_VERSION_ID/redact \
    -X POST \
    -H 'anthropic-version: 2026-10-21' \
    -H 'anthropic-beta: managed-agents-2026-04-01' \
    --aws-sigv4 "aws:amz:$AWS_REGION:bedrock" \
    --user "$AWS_ACCESS_KEY_ID:$AWS_SECRET_ACCESS_KEY" \
    -H "x-amz-security-token: $AWS_SESSION_TOKEN"
```

Since the URL already identifies the target, no JSON payload is sent. The command invokes the beta Redact a Memory Version endpoint of the Claude API on Amazon Bedrock.